**Scripting a retry for failed Helm installs of our Claude Platform MCP tunnel. What cleanup belongs in the script, and in what order?**

Capture the logs first. The setup component runs as a pre-install hook Job, and a failed Job is left in the cluster so that you can inspect it:

```bash
kubectl logs job/mcp-tunnel-setup -n mcp-tunnel
```

Then uninstall the release and delete the Job yourself, because Helm doesn't manage hook resources:

```bash
helm uninstall mcp-tunnel -n mcp-tunnel
kubectl -n mcp-tunnel delete job mcp-tunnel-setup
```

The Job has to be gone before the install is retried, so run your install command after these two lines. MCP tunnels on Claude Platform are in research preview.